The Code of Conduct in Anthropic's GitHub repository anthropics/claude-for-financial-advisors, home of the Claude for Financial Advisors plugin for Claude Cowork, opens with a commitment. The project commits to providing a welcoming and respectful environment for everyone who participates. That commitment holds regardless of a person's age, body size, disability, ethnicity, gender identity and expression, level of experience, nationality, personal appearance, race, religion, or sexual identity and orientation.